Kenji, a data analyst, wrote a Python weather-lookup server that imports `requests`. He installed the package with pip long ago, yet the server can't find it when Claude Code launches it. On his new laptop, the `uvx` command is missing as well.

His program is an MCP server, which gives Claude tools, and both problems concern `uvx`. That command comes from installing uv, a Python package manager from Astral. `uvx` runs the server with the MCP Python SDK in a temporary environment, and packages installed with pip aren't part of it. Any extra package has to be named with `--with` after `uvx`:

```bash
claude mcp add --scope user weather -- \
  uvx --with requests --from "mcp[cli]==2.4.0" mcp run /path/to/server.py
```

If a `weather` entry already exists, Kenji removes it first with `claude mcp remove weather --scope user`.